**Taking over a session from another process: which runs are still open?**

*During deploys a new instance picks up Claude Managed Agents (beta) sessions that the old one started. It has the session ID and nothing else about the dynamic workflow runs.*

Rebuild the picture from the session's event history, since no endpoint lists runs. List the session's events with `types[]` set to `workflow_run.created` and `workflow_run.status_ended`. Collect the `workflow_run_id` of every created run, then remove each ID that also has an end event. Whatever remains is open.

A `workflow_run.error` doesn't close a run, so it plays no part in this calculation. The same procedure works after any reconnect. Seed your stream loop's set of open runs with the result and keep updating it from those two event types.